**Which folder holds the conversations? Claude Desktop, Claude for Government, mixed fleet of Windows, Mac and Linux.**

Conversation content lives under the application data directory, whose path depends on the operating system:

| Operating system | Application data directory |
|---|---|
| Windows | `%LOCALAPPDATA%\Claude-3p` |
| macOS | `~/Library/Application Support/Claude-3p` |
| Linux | `~/.config/Claude-3p` |

Code sessions, the software development mode in Claude Desktop, are the exception. Their transcripts go to Claude Code's own folder in the user's home directory, `~/.claude/projects`. An inventory of local conversation content on a Claude for Government workstation therefore has to include both locations: the `Claude-3p` directory and the `~/.claude/projects` folder.